**`/list-agents`: cloud and Remote Control rows**

`/list-agents`, the Claude Code command that lists the sessions Claude can reach, includes two kinds of session from beyond this machine: your cloud sessions and your Remote Control sessions on other machines. Both are shown while the current session is connected to Remote Control. Sessions on your other machines carry the label `Remote Control`. When such a session's Remote Control connection has dropped, Claude Code gives its status as `offline`.